Although the SDK tool runner (beta) automates tool use with Claude, it is the wrong choice in three situations. The first is human-in-the-loop approval, the second is custom logging, and the third is conditional execution of tools. An application with any of these needs should use the manual tool-use loop instead, in which the developer's own code handles tool calls, tool results, and conversation management.